On a Saturday morning, staff at a car rental company report that Claude can no longer check fleet availability. Nothing was deployed overnight, and the developer on duty suspects that something simply ran out.

For a Claude Enterprise MCP tunnel, three expiries make requests fail:

- the connect token, which lets a tunnel client connect and receive requests
- the server certificate, which identifies your proxy to Anthropic
- the certificate authority (CA), which signs the server certificate

An expired setup token isn't a suspect, because a running install doesn't need one.

The developer should also confirm where the certificates came from. The lifetimes of 90 days for the server certificate and 5 years for the CA apply when the tunnel stack's setup component creates them. With your own certificates, you need no setup token and the upkeep differs.